**What does my computer need before I pull my Claude for Government Web chats into Claude Desktop?**

Check the app version and the disk space. Claude Desktop has to be on version 4.29.0 or later, so update it and then restart the app. You can also ask your IT administrator to update it for you.

For storage, plan for 10 GB of free disk space on the computer that will receive the import.

There is one account requirement as well: you must have had an account on Claude for Government Web (the web app), and its work email address must match the one on your Claude Desktop account.